Paying again for a prefix that was already cached is the risk when a Claude Messages API conversation moves to another effort level through the request's top-level setting, since that change may invalidate the prompt cache partly or entirely. A second route to a new effort level avoids the loss. It is available only where the chosen model and its `thinking` settings accept it, so support needs checking first. That cache-preserving route is per-message effort.